An online bookstore routes jobs to different Claude models: one tags reviews, another writes catalog entries. Every job must come back as JSON in a set shape, so the router needs an allowlist of models that can do this.

Structured outputs, which hold Claude's reply to a JSON Schema, are supported on these model IDs:

- Fable: `claude-fable-5-2`, `claude-fable-5-1`, `claude-fable-5`
- Mythos: `claude-mythos-5-2`, `claude-mythos-5-1`, `claude-mythos-5`, `claude-mythos-preview`
- Opus: `claude-opus-5-6`, `claude-opus-5-5`, `claude-opus-5`, `claude-opus-4-8`, `claude-opus-4-7`, `claude-opus-4-6`, `claude-opus-4-5-20251101`
- Sonnet: `claude-sonnet-5-6`, `claude-sonnet-5-5`, `claude-sonnet-5`, `claude-sonnet-4-6`
- Haiku: `claude-haiku-5-5`, `claude-haiku-4-5-20251001`

Two of the IDs carry a date suffix, which the allowlist should copy exactly. If the bookstore shares one schema across jobs, it should account for the rules and limits that differ on Claude 5.5 and earlier models.